**Q: How do I ship our team's color scheme inside a Claude Code plugin?**

Save it as `themes/<slug>.json` in the plugin. The file uses the same custom theme format that users write for themselves in `~/.claude/themes/`. Once the plugin loads, the theme shows up in the `/theme` picker next to the user's own themes, listed under the `name` set inside the file. There is also a manifest key for themes, `experimental.themes`, in `.claude-plugin/plugin.json`. Be careful with it: setting that key replaces the scan of the `themes/` folder instead of adding to it. If your files already sit in `themes/`, you can leave the key unset and the folder scan finds them.